**Self-check instruction in the `system` prompt (Claude Managed Agents, beta)**

A self-check instruction is a line in an agent's `system` prompt telling it to check its own work before it replies. For an agent that answers one question at a time, this line, together with access to the documents and tools the job needs, is a recommended route to accuracy in place of added checker agents. A Python example:

```python
agent = client.beta.agents.create(
    name="Product manual Q&A",
    model="claude-opus-5-6",
    system="Answer questions from the product manuals. Check your own work before you reply.",
    tools=[{"type": "agent_toolset_20260401",
            "default_config": {"permission_policy": {"type": "auto"}}}],
)
```